Stable rather than beta, and eligible for zero data retention (ZDR) apart from restrictions that apply to Covered Models: that is the standing of Claude Platform's geographic controls over inference and storage. The stable status holds on Claude Models on Google Cloud (Anthropic managed), on Claude Platform on AWS and on the Claude API. The feature is named data residency.